After a busy holiday weekend, the developer of a campground reservation site counts hundreds of identical AI agents. The cause is in the Java chat handler, which defines the camping assistant afresh each time a visitor opens the chat window.

Agents in Claude Managed Agents are persistent: one is created once and referenced by ID afterward. The fix has two parts. First, run `client.beta().agents().create` a single time, during setup, and store the ID it returns. Second, have the chat handler pass that stored ID to every `client.beta().sessions().create` call, so each visitor gets a new session backed by the same agent.

`agents().create` should not appear in the request path at all. In the Anthropic Java SDK these calls live in the beta namespace, and the session builder receives the ID in the form `.agent(agent.id())`.